The `effort` setting on an agent's `model` does not follow a session that overrides `model` in Claude Managed Agents (beta). An override passed through `agent_with_overrides` replaces the entire `model` object, and `effort` is part of that object. Without its own `effort`, the override runs at the default effort level of the model it names. To choose a level, set `effort` inside the override's `model` object. The level must be one that model supports, or the create request returns a 400 error.